**Rewriting a Java Bedrock integration in Go: what replaces `BedrockBackend`?**

*Here's our current setup for Claude Opus 4.6 with US routing.*

```java
import com.anthropic.bedrock.backends.BedrockBackend;
import com.anthropic.client.AnthropicClient;
import com.anthropic.client.okhttp.AnthropicOkHttpClient;

AnthropicClient client = AnthropicOkHttpClient.builder()
    .backend(BedrockBackend.fromEnv())
    .build();
```

In the Anthropic Go SDK, the counterpart is an argument to `anthropic.NewClient`, supplied by the `bedrock` package:

```go
import (
	"context"

	"github.com/anthropics/anthropic-sdk-go"
	"github.com/anthropics/anthropic-sdk-go/bedrock"
)
// ...
client := anthropic.NewClient(
	bedrock.WithLoadDefaultConfig(context.Background()),
)
```

Both forms use the default AWS credential provider chain, so credentials are resolved the same way. The model ID carries over unchanged: `us.anthropic.claude-opus-4-6-v1` selects Amazon Bedrock's US regional endpoint in either language, sent to a covered region such as `us-west-2`. Models numbered 4.6 or lower don't support API version `2026-10-21` on `bedrock-runtime`, so install and pin the last major SDK version before it.